**Claude Code default data services on third-party providers**

Amazon Bedrock, Google Cloud's Agent Platform, Microsoft Foundry and Claude Platform on AWS share the same Claude Code defaults. Error reporting, telemetry (usage metrics) and bug reporting through `/feedback` all start disabled on these four providers. Two services are exceptions and run by default on every provider: session quality surveys (the "How is Claude doing this session?" prompt) and the WebFetch domain safety check, which tests a hostname against Anthropic's blocklist. Metrics default to on instead when a host platform sets `CLAUDE_CODE_PROVIDER_MANAGED_BY_HOST`.